**Where your system prompt lands when a request has tools**

A system prompt that you write gets combined with other material once you call the Claude API with the `tools` parameter. Formatting instructions come earlier, followed by your tool definitions in JSON Schema. Your own text is placed after those definitions, and the tool configuration comes last. The API assembles this combined text to direct the model to use the specified tools, and it is called the tool use system prompt.